Imagine transcripts recorded under one account and replayed under a second account for evaluation. If the model is Claude Mythos 5.2 and the two accounts are not linked, the earlier reasoning in those transcripts is discarded. Routing each replay through the originating account, or one linked to it, avoids the loss. The rule behind this is that the API drops `claude-mythos-5-2` thinking blocks that came from another account.